**Project documents in the Claude Compliance API**

The Claude Compliance API handles project documents through three endpoints that share one base path, `/v1/compliance/apps/projects/documents/{document_id}`. The placeholder `{document_id}` stands for the particular document being addressed. Two of the endpoints read a document, and the third removes it.

```
GET    /v1/compliance/apps/projects/documents/{document_id}
GET    /v1/compliance/apps/projects/documents/{document_id}/metadata
DELETE /v1/compliance/apps/projects/documents/{document_id}
```

The first operation is named "Get project document content". A `GET` request to the bare path returns detailed information for one specific project document, and that information includes the text of the document itself.

Adding `/metadata` to the path selects the second operation, "Get project document metadata". It returns descriptive information about the document and leaves out the content body. A caller who has read the metadata and then wants the words of the document has to call the sibling endpoint, which is the same path without the `/metadata` suffix.

The third operation, "Delete project document", uses the bare path again with a different HTTP method. Sending `DELETE` to `/v1/compliance/apps/projects/documents/{document_id}` deletes that project document for compliance purposes.

Two things therefore separate the endpoints from each other. The `/metadata` suffix distinguishes the two reads, one with the text and one without it. The HTTP method distinguishes reading from deleting, because the content endpoint and the delete endpoint have an identical URL and differ only in using `GET` or `DELETE`.